**Updating customer personas when new interviews arrive**

Suppose a team builds customer personas with Claude and collects another round of interviews a few weeks afterward. The aim is to refine the existing personas using both the old and the new material, without rebuilding from nothing in a new chat. That works when the first batch of research was uploaded to a workspace where Claude keeps access to it across conversations. In Claude, that workspace is a Project, the feature suited to ongoing work.